**Tracking participants and connection state in a Zoom Video SDK web app**

Keeping a participant list current in the Zoom Video SDK for Web means handling arrays: joins, departures and updates each arrive as `ParticipantPropertiesPayload[]`, through `user-added`, `user-removed` and `user-updated` respectively. Changes in connection state come separately as a `ConnectionChangePayload` on `connection-change`. The partner-built Zoom plugin's web reference groups these four under the heading "Session Events". Handlers are attached with the `VideoClient` method `on(event, callback)`.

```typescript
const client = ZoomVideo.createClient();
client.on('user-added', (participants) => { /* ParticipantPropertiesPayload[] */ });
client.on('connection-change', (payload) => { /* ConnectionChangePayload */ });
```